The `Anthropic-Version` and `Authorization` headers both appear in the documented `--debug` output of `ant beta:agents list`, the `ant` CLI command that lists agents (a beta resource) on the Claude API. In that example, the version header has the value `2026-10-21`, and authentication uses a Bearer credential whose value is redacted in the printout.

```text
Anthropic-Version: 2026-10-21
Authorization: Bearer <REDACTED>
```